# Migration Note: From Raw HTTP Streaming to the Claude TypeScript SDK

A service that began by streaming the Claude API over raw HTTP has to understand the wire format itself. Without an SDK, the response is a series of Server-Sent Events, each made of an `event:` line that names the type and a `data:` line whose JSON has the same name in its `type` field. The old handler below received the contents of each `data:` line.

```typescript
function handleData(json: string) {
  const e = JSON.parse(json);
  if (e.type === "content_block_delta" && e.delta.type === "text_delta") {
    process.stdout.write(e.delta.text);
  }
  if (e.type === "message_delta") {
    console.log(e.delta.stop_reason, e.usage.output_tokens);
  }
}
```

Both branches mirror real payloads. Text comes in `content_block_delta` events with a `text_delta` inside, such as `{"type":"content_block_delta","index":0,"delta":{"type":"text_delta","text":"Hello"}}`. The second branch reads `stop_reason` from within `delta` but `usage` from the event's top level, matching `{"type":"message_delta","delta":{"stop_reason":"end_turn"},"usage":{"output_tokens":12}}`.

With `@anthropic-ai/sdk`, the replacement is shorter:

```typescript
const stream = client.messages.stream({
  model: "claude-opus-5-6",
  max_tokens: 64000,
  messages: [{ role: "user", content: "Name three rivers" }],
});

stream.on("text", (text) => {
  process.stdout.write(text);
});

const message = await stream.finalMessage();
console.log(message.stop_reason, message.usage.output_tokens);
```

Two habits from the old code should be left behind. The first is manual filtering of `content_block_delta`: for plain text, the `text` listener is simpler because it receives only the delta string. The second is hand-made completion tracking. Porting it as a `new Promise()` around `.on()` listeners is a mistake, because `finalMessage()` already covers completion, errors and aborts internally.